The `thinking` field cannot turn thinking off on Claude Opus 5.6. Sending `thinking: {"type": "disabled"}` returns a 400 error at every effort level, so changing `output_config.effort` does not help. A request migrated from an earlier model that ran with thinking off should omit the field altogether (`Thinking` in C# and Go), as this Python Messages API call does:

```python
response = client.messages.create(
    model="claude-opus-5-6",
    max_tokens=4096,
    messages=[{"role": "user", "content": "Summarize this changelog"}],
    output_config={"effort": "low"},
)
```